An application security reviewer at a bank has spent too many afternoons dismissing scanner alerts that turned out to be nothing. Before trying another tool, he wants to know how its findings get checked. The Claude Security plugin for Claude Code, which Anthropic announced in beta on Jul 22, 2026, works in three stages. First it maps the repository. Then it sends agents, which are AI workers given a task, to look for vulnerabilities. Finally, separate agents verify each finding. The detail that matters to the reviewer is the word "separate": the agents that confirm a vulnerability are different from the agents that reported it, and every finding goes through that verification step.